A physics graduate student is preparing for a reading group and wants to go through a preprint with highlights on the important passages. The only link he copied is the arXiv abstract page, with `/abs/` in its address, and he expects to have to go back for the file.

That trip is unnecessary with the PDF Viewer plugin from the anthropics/knowledge-work-plugins GitHub repository. Its `view-pdf` skill, which tells Claude how to show and annotate PDFs interactively, lists arXiv as a supported source, and arXiv `/abs/` URLs are converted to the PDF automatically.

Claude can pass the link as the `url` argument of `display_pdf`, the tool that opens a document in the viewer. The automatic conversion is stated for arXiv. For other sites such as bioRxiv, Zenodo or OSF, the skill says to use the direct PDF link and not the landing page.